**What can I do with Claude Code managed settings for RBAC Groups through the API? I'm just starting to look at this.**

The beta Claude API for organizations has an RBAC Groups resource for Claude Code managed settings, and it offers four operations: list, get, set and delete. All four sit under the path `/v1/organizations/claude_code/managed_settings/rbac_groups`. List uses that path as it is, while get, set and delete work on one group and append its ID, written `{rbac_group_id}`:

```
GET    /v1/organizations/claude_code/managed_settings/rbac_groups
GET    /v1/organizations/claude_code/managed_settings/rbac_groups/{rbac_group_id}
POST   /v1/organizations/claude_code/managed_settings/rbac_groups/{rbac_group_id}
DELETE /v1/organizations/claude_code/managed_settings/rbac_groups/{rbac_group_id}
```

In that order, the requests list the groups that have settings, retrieve one group's settings, create or replace them, and delete them.